**A 400 response when reading a service account's membership**

If `GET /v1/organizations/workspaces/{workspace_id}/service_accounts/{service_account_id}` answers with status 400, check whether the workspace has been archived. A request that names an archived workspace gets 400 instead of a membership record. Archiving on the other side, of the service account, produces a 404 rather than a 400. Both behaviors belong to the Claude API's beta organization endpoint called Get Service Account Workspace Member.